Transfer students ask a credit-matching service whether one chemistry course counts at their new university. To answer, the service loads an entire course catalog for two paragraphs of it, and token spending climbs with every question.

Dynamic filtering in Claude's web fetch tool addresses this. With `web_fetch_20260209` or a later version, Claude can write and run code that filters the fetched content first, so only the relevant part is loaded into context. It is particularly useful for extracting sections of long documents, processing structured data from webpages and filtering relevant information from PDFs, which covers catalogs in either format. The Messages API tool entry is:

```json
{"type": "web_fetch_20260318", "name": "web_fetch"}
```

The feature is available with Claude 4.6 and later models and Claude Mythos Preview, but not on Microsoft Foundry deployments hosted on Azure.